A drug order in FHIR R4 can name its drug either by coding it in place or by pointing at a Medication resource with `medicationReference`, for example `{"reference": "Medication/123"}`. The in-place form looks like this:

```json
"medicationCodeableConcept": {
  "coding": [{"system": "http://www.nlm.nih.gov/research/umls/rxnorm", "code": "1049502", "display": "Acetaminophen 325 MG"}]
}
```

Either choice fills the `medication[x]` element of MedicationRequest. The `fhir-developer` skill in Anthropic's Claude for Healthcare plugin lists that element as required in its resource examples reference, together with `status`, `intent` and `subject`.